**Get Per-User Cost refresh interval**

Get Per-User Cost (`GET /v1/organizations/analytics/user_cost_report`), one of the legacy Claude Enterprise usage and cost reports, serves data that is typically refreshed every 4 hours. The 4-hour figure is the typical cadence, so the response's `data_refreshed_at` field, which holds the timestamp of the export that was served, shows how current a given response actually is. Data past that timestamp is incomplete.